**Q: Is there a checklist for what a financial prompt to Claude should contain? My results keep coming back with a lot I don't need, and sometimes without the one number I wanted.**

Four things belong in the prompt:

1. Company tickers, such as MSFT for Microsoft.
2. Exact metric names, such as operating margin or free cash flow.
3. Specific time periods, such as Q1 2023 through Q4 2024.
4. The output format you want.

Both of your symptoms are what missing instructions can produce. Claude has access to vast amounts of financial data through multiple sources, so without specifics you may receive more data than needed or miss critical metrics. Spelling out those four items saves time and improves accuracy.